`defer_loading` is a boolean tool option, `false` by default, in the Claude Messages API's beta MCP connector. Setting it to `true` means the tool's description is not sent to the model initially; it is used with the tool search tool, which searches across large tool sets. The other option, `enabled`, defaults to `true` and decides whether the tool is enabled. Both can appear in an `mcp_toolset`'s `default_config` for all of a Model Context Protocol (MCP) server's tools, or in `configs` for one tool.

```json
{
  "type": "mcp_toolset",
  "mcp_server_name": "example-mcp",
  "default_config": {
    "enabled": true,
    "defer_loading": true
  }
}
```